**`bound to a different conversation`**

A model provider can use this phrase about a thinking block when it fails a request. It matters in Claude Desktop on third-party (3P) with an LLM gateway when every message in one conversation fails and new conversations work. The administrator searches the gateway's logs for the provider's response to a failed request that carries earlier thinking blocks. If that response contains this phrase, or calls a thinking block's signature invalid, the administrator compares it with what the gateway returned for the same request. A different status code or error body points to the gateway requirements for preserved thinking.